**Q: What happens at Medallion when Claude Tag isn't sure of an answer?**

It brings in a human expert. Medallion, which automates provider credentialing, licensing, and payer enrollment, uses Claude Tag (Anthropic's beta product for working with Claude in Slack) to answer engineers' questions about payer rules. Medallion CTO Armaan Sarkar described the low-confidence case in an Anthropic article dated September 14, 2026: "When it isn't confident, it tags in the right expert, and their response becomes the basis for future answers on related topics." By Sarkar's account, then, the expert's reply handles the question at hand and also feeds Claude Tag's later answers, since past expert responses are among the materials it answers from.